# Network intermediaries between Claude Code and Amazon Bedrock

In many companies, a VPN, a TLS inspection proxy or a gateway sits between a developer's machine and AWS. Such an intermediary can affect three parts of a Claude Code session on Amazon Bedrock: certificate trust, sign-in and streaming.

**Trust.** Claude Code's CA certificate store configuration covers its requests to AWS. Model discovery and token counting use it, as do the STS and SSO role-credential calls that resolve AWS credentials and the Bedrock setup wizard's credential verification and model checks. Placing the corporate root certificate in the OS trust store or in the `NODE_EXTRA_CA_CERTS` bundle is enough for these requests, with nothing Bedrock-specific to add. Versions before v2.1.261 had gaps in this coverage, so use that version or a later one.

**Sign-in.** AWS SSO relies on a browser flow, which corporate VPNs and TLS inspection proxies can interrupt. The credentials then remain expired. When a later request discovers this, Claude Code runs its `awsAuthRefresh` setting again and a new tab opens, which can repeat as a loop. To stop it, remove `awsAuthRefresh` from the settings file and log in from the shell before starting Claude Code, naming your AWS profile:

```bash
aws sso login --profile=your-profile-name
```

**Streaming.** Responses to `InvokeModelWithResponseStream` arrive in a binary event-stream format under the header `Content-Type: application/vnd.amazon.eventstream`. A gateway or proxy must deliver that body and its headers exactly as Amazon Bedrock produced them. Alterations can lead to a content-type error or to a slower non-streaming fallback, and unmodified forwarding fixes either one.